**Q: Streaming with web fetch on the Claude Messages API. The opening tool block has no URL in it. Where is it?**

The URL comes in a later event. A fetch call opens with a `content_block_start` event whose block is a `server_tool_use` (a call to a tool that Anthropic runs) with an `id` and `"name": "web_fetch"`. The URL follows in a `content_block_delta` event, where the delta's type is `input_json_delta` and `partial_json` holds the tool input as JSON text:

```sse
event: content_block_start
data: {"type": "content_block_start", "index": 1, "content_block": {"type": "server_tool_use", "id": "srvtoolu_xyz789", "name": "web_fetch"}}

event: content_block_delta
data: {"type": "content_block_delta", "index": 1, "delta": {"type": "input_json_delta", "partial_json": "{\"url\":\"https://example.com/article\"}"}}
```

Both events share `"index": 1`. Unescaped, the `partial_json` string reads `{"url":"https://example.com/article"}`.